Carlos, who manages shared tooling for a QA group, was told that several of the team's shortcuts had disappeared from Claude Code. On startup he saw:

```text
Not loaded: rename .claude/skills/anthropic-skills, then restart — its name uses "anthropic-skills", a name reserved for the skills synced from your claude.ai account
```

His notice also ended with `· 2 more`. Claude Code refuses skills, commands and saved workflows named `anthropic-skills` or starting with `anthropic-skills:`. The startup notice says what to change for the first refused item only: a folder or file to rename, a `name:` line to edit, or a workflow to rename. The trailing count meant two further items were refused, and the debug log names each one. That log is kept only in debug mode, for example with `claude --debug-file <path>`.

Carlos renames each item or edits its `name:` line, then restarts the session.